`workspace:manage_tunnels` identifies the access token used to manage MCP tunnels on Claude Platform. The token is obtained through Workload Identity Federation, and an API key is not the credential for this job. Inside the Claude Console, permission depends on organization role instead: the admin role is needed to manage tunnels, and organization developers get a view of them with no ability to make changes.